**Making bash tool logs durable and traceable**

An audit record of a command run for Claude's bash tool should be both retained and traceable to its request. For tracing, the application adds identifying details, for example the end user and the `tool_use_id` of the tool call in the Claude API conversation. For retention, it directs the records to a file or to its logging pipeline. That redirection is needed in Python because records go to `stderr` by default under `logging.basicConfig(level=logging.INFO, format="%(asctime)s %(message)s")`.